Fatima leads a sales enablement team but has no admin role in her company's Claude Enterprise organization. She knows her team's work better than anyone in IT does, and she wants to see how her people use Claude without waiting on someone else.

The organization's owner can give her that access. In Claude Enterprise, owners can let team leads who aren't admins run smart reports for their own groups. A smart report shows what a team gets done with Claude, what it costs, and recommendations for spreading what works. Anthropic's stated reason for this option is that the people closest to the work can then act on the findings. Once an owner enables it, Fatima can run reports covering her own group without becoming an admin.